**Q: Logs and metrics from Claude Desktop on third-party (3P) arrive in our OpenTelemetry collector, but the trace view is empty. Did I miss something?**

Traces are a beta feature, and the export doesn't include them unless you set `otlpTracesEnabled` to `true`:

```json
{
  "otlpEndpoint": "https://otel-collector.example.com:4318",
  "otlpTracesEnabled": true
}
```

Once that's set, chats, tasks, and Code sessions record a trace for each user interaction. Each trace has spans for model requests and tool executions. Every event emitted during a span carries that span's `trace_id` and `span_id`, which lets you connect an event to the span it happened in. The span structure may change while the feature is in beta.